**A starter config for two models with sensible limits**

*Hi all! I'm setting up Claude Desktop on third-party (3P) and want people to get Claude Sonnet 5 by default, with Claude Opus 5 available. Nobody should go above high effort, and each new chat should reset to the defaults. Could someone show me the whole thing?*

Here is a complete configuration:

```json
{
  "inferenceModels": [
    { "name": "claude-sonnet-5", "maxEffort": "high" },
    { "name": "claude-opus-5", "maxEffort": "high" }
  ],
  "defaultModelEffort": "medium",
  "alwaysStartWithDefaultModel": true
}
```

Claude Sonnet 5 is the default because it comes first, and `defaultModelEffort` starts it at medium. Each `maxEffort` caps its model at high, and `alwaysStartWithDefaultModel` makes every new conversation and session begin from those defaults. Use the exact IDs your provider expects, such as `us.anthropic.claude-sonnet-5` on Amazon Bedrock.